**What exactly should I type to get Claude Cowork to triage my unread messages and draft replies?**

With connectors added for Slack, Gmail and Teams (Teams comes through the Microsoft 365 connector), copy in the suggested message sweep prompt:

```
Sweep my unread Slack DMs and mentions, Teams activity feed, and Gmail inbox from the last 24 hours. Group everything by topic, not by app. For each topic, tell me whether it needs a reply from me, needs reading, or is just FYI. Draft a reply for everything in the first bucket and keep each to three sentences or fewer.
```

The "first bucket" means topics that need your reply, so only those get drafts. Claude can save drafts in Slack and Gmail, but Teams drafts remain in the chat.